Gustavo Banda maintains a Python service that loads serialized data, renders pages in the browser and pulls in many third-party packages. He wants to know whether a security reviewer looks past the classic database flaws. The README of Anthropic's claude-code-security-review GitHub Action says it detects five further kinds of problems that matter to him.

Code execution covers remote code execution (RCE) through deserialization, pickle injection and eval injection. Cross-site scripting (XSS) is covered in its reflected, stored and DOM-based forms. Supply chain risks include vulnerable dependencies and typosquatting. Configuration security takes in insecure defaults, missing security headers and permissive CORS. Business logic flaws include race conditions and time-of-check-time-of-use (TOCTOU) issues. His deserialization code, his templates and his dependency list each map to one of the first three categories.